A logistics company's Claude Managed Agents agent has a dozen custom tools, and its builders wanted links from nearly all of them to be fetchable, apart from one noisy log reader. Dmitri has inherited the agent and wants to see which tools were left out.

The `anthropic_beta_agent` data source in the Anthropic Terraform provider (public beta) shows this under `tools.agent_toolset_20260401.configs.web_fetch.url_sources`. Both `client_tool_results`, for custom tools, and `server_tool_results`, for web_search and web_fetch, have an `except` attribute. Its read-only `tools` list names the tools whose results do not contribute URLs for the web_fetch tool.

An `except.tools` list holds between 1 and 128 entries, and every entry has a different name. Dmitri will not find an empty exclusion list standing for "exclude nothing", because an empty `except.tools` list is rejected. To leave out no tool's results, "all" is used instead.